**Side by Side: A Cloud VM and a Rack Server Running MCP Tunnels**

Two teams with access to the MCP tunnels research preview on Claude Platform each plan a Docker Compose deployment. Team A has a cloud VM with a metadata server that issues OIDC tokens. Team B has a rack server with no OIDC identity provider at all. That single difference sends them down separate paths.

| | Team A: cloud VM | Team B: rack server |
|---|---|---|
| Path | Programmatic access (recommended) | Manual |
| Tunnel origin | Created by setup, or attached from the Console | Always created in the Claude Console |
| Tunnel token | Fetched by the setup component | Retrieved from the Console by hand |
| CA and server certificate | Generated by setup | Generated by the team |
| CA registration | Done by setup | Done in the Console |
| Extra tool | None listed | `openssl` 1.1.1 or later |

Team A controls the tunnel's origin with one variable. Leaving `TUNNEL_ID` unset tells the setup component to create a tunnel, while exporting a `tnl_...` ID from the Console makes it attach to that one. Team B has no such switch. Were the rack server enrolled in SPIFFE, which is another kind of OIDC identity provider, programmatic access would become available to it.

The remaining prerequisites are the same for both machines:

- Docker and Docker Compose are installed.
- Outbound 443 TCP to `api.anthropic.com` is allowed.
- Outbound 7844 to the tunnel edge is allowed over both TCP and UDP.
- At least one MCP server is running and reachable from the host at the address that will be listed under `routes` in the proxy configuration.